**`token exchange failed with status 401` in `mcp-publisher login http`**

`token exchange failed with status 401` is the error that `mcp-publisher login http` reports when the official MCP Registry (in preview) cannot use the publisher's verification endpoint, `/.well-known/mcp-registry-auth`. It can appear although every other client receives the file correctly. The login error also carries the failure that the Registry met during its own fetch. Examples of that detail:

```text
dial tcp <ip>:443: i/o timeout
HTTP 403: failed to fetch key from ...
HTTP 301: failed to fetch key from ...
```